To let Claude fill forms, pull content from pages, move between websites, and inspect or interact with a page's DOM elements, one Anthropic project uses a custom Playwright-backed browser tool. It serves as a complete reference implementation for browser automation with Claude. That project is the Browser Use Demo, found among the Claude Quickstarts in the anthropics/claude-quickstarts repository on GitHub.